**What Claude sees after a browser call succeeds or fails**

In a custom driver for the browser toolset (beta, Anthropic Python and TypeScript SDKs), the return value of each action method, or member, decides the content Claude reads. Success and failure differ in one structural way. A failed call yields an error result with no state block attached. A call that succeeds yields a result whose last piece is assembled from the driver's report of browser state, and that final piece is the `browser_state` block.